**New to Terraform here. How should I declare the variable that holds the secret for a vault credential in the Anthropic provider?**

Mark it as ephemeral:

```hcl
variable "credential_secret" {
  ephemeral = true
}
```

In the Anthropic Terraform provider, secrets for vault credentials and for a deployment's GitHub repository go in write-only arguments, whose names end in `_wo`. Every variable that supplies one of those arguments should be declared with `ephemeral = true`. The reason is the saved plan, which records the value of each variable that isn't ephemeral. An ordinary variable would put your secret in the plan file, even though the argument it feeds is write-only.